**Jittered backoff**

Jittered backoff, meaning retries that wait with some randomness before trying again, is the condition for running an eval at full speed in the `/claude-api hillclimb` loop. With it in place, the runner's concurrency should be maxed out up to the rate limit, since the loop on a Claude-powered app advances only as fast as each pass finishes. Lacking it, a hot retry loop in a shared-quota environment turns somebody else's burst of traffic into zero scores for the eval.